Getting a hook from a first draft to a trial inside Claude Code can follow a set order. After the script is written, `hook-linter.sh` lints it, `test-hook.sh --create-sample PreToolUse` produces test input, and `test-hook.sh -v` tests the hook. Only then is the hook added to the plugin's `hooks/hooks.json`, which `validate-hook-schema.sh` validates. The last step is a test in Claude Code with `claude --debug`. This seven-step sequence is the "Typical Workflow" in the scripts README of the plugin-dev toolkit's hook-development skill.